`_request_id` and `stream.request_id` are two places where the Anthropic TypeScript SDK exposes a request ID. Most methods, `client.messages.create()` among them, set `_request_id` on the top-level object that they return. A stream from `client.messages.stream()` offers `stream.request_id`, which you read inside a `text` event handler or after `await stream.finalMessage()`.

```typescript
// message returned by client.messages.create()
console.log(message._request_id);

// stream returned by client.messages.stream()
await stream.finalMessage();
console.log(stream.request_id);
```

Nested objects lack `_request_id`, and so do messages built from a stream.